Fast mode for Claude Opus 4.7 was deprecated on June 25, 2026, with removal set for July 24, 2026. After removal, a Claude API request to `claude-opus-4-7` that sets `speed: "fast"` returns an error. Claude Opus 4.6 behaves differently: since its own fast mode was removed, it runs such requests at standard speed with no error. The migration path from Claude Opus 4.7 is fast mode for Claude Opus 4.8.